The Activity Feed of the Compliance API becomes readable with AWS credentials on Claude Platform on AWS only after the Compliance API has been turned on, and the same goes for using the Safety Cases API, which is in beta. Turning it on happens in the Claude Console. It takes two things together: the Admin role and the `UpdateComplianceSettings` IAM action.